**Q: What does a morning summary from the Small Business plugin's inbox-manager look like, and does mail ever get passed to other skills?**

The triage rules for the inbox-manager skill in Anthropic's Small Business plugin include a worked example built on a made-up business, Okonkwo Mechanical, whose inbox has 63 new emails. The summary shows "Needs you (4)" as a numbered list led by a permit renewal expiring Friday, then "Drafted and waiting (11)" and "Handled (48)," both broken down by type. A fourth part, "Handed off (3)," shows mail being passed along: two vendor bills go to `ap-processor` and one web form inquiry goes to `speed-to-lead`.